**Q: My team isn't part of the MCP organization at all. Can we still create an extension of our own, and would MCP govern it?**

You can create one, and you would govern it yourselves. SEP-2133, the Model Context Protocol (MCP) extensions proposal created on 2025-01-21, calls this an unofficial extension: it may be introduced and governed by developers outside the MCP organization, and MCP governance does not recognize it. The categories that the proposal itself defined were official extensions, maintained by MCP maintainers, and experimental extensions, incubated within the MCP organization. It also said that externally maintained extensions would likely come at a later stage. That remark dates from the proposal, which is now a historical record, so look to the current MCP specification for the present position.